**Q: Is there a way to tell whether someone's browser can handle Zoom Video SDK video before I initialize everything? And should I be creating a new client each time?**

Yes to the check, and no to repeated clients. In the web Zoom Video SDK example from the partner-built Zoom plugin for Claude, the client returned by `ZoomVideo.createClient()` is a singleton, and the initialization function is meant to be called once. Between creating the client and calling `client.init()`, the example runs an optional compatibility check. `ZoomVideo.checkSystemRequirements()` returns an object with `video` and `audio` flags, and the example throws "Browser not compatible" if either one is false.

```javascript
client = ZoomVideo.createClient();

const compatibility = ZoomVideo.checkSystemRequirements();
if (!compatibility.video || !compatibility.audio) {
  throw new Error('Browser not compatible');
}
```